`atlas_doc_format` is a Confluence Cloud body format whose value is a JSON string containing an ADF document. Because the document arrives as a string inside the JSON response, it has to be parsed again. The confluence-api skill in Anthropic's claude-tag-plugins repository shows how with jq:

```
jq '.body.atlas_doc_format.value | fromjson'
```

When writing, the value must likewise be a JSON-encoded string and not a nested object.